**`'resume'` in the `ExitReason` type**

`'resume'` was added to the `ExitReason` type in version 0.2.79 of the Claude Agent SDK for TypeScript. `ExitReason` describes why a session ended, and the new value identifies session ends that a resume triggered. The addition was made for hooks, which could then tell resume-triggered endings apart from other ways a session ends.